`api_zero_data_retention_enabled` is a Boolean setting that Anthropic's Compliance API reports for Claude Console organizations through `GET /v1/compliance/organizations/{organization_id}/settings`, the effective organization settings endpoint. It tells whether Anthropic has turned on zero data retention for the organization. The flag describes the organization level, and its value might not apply to workspaces that have their own retention setting.